**Design note: handling an outage in the API behind an MCP tool**

*Context.* The tool `find_available_rooms` lists meeting rooms for staff by calling a booking API. It runs on an MCP server written with version 2 of the MCP Python SDK. This note covers the case in which the API sends no response.

*Requirement.* MCP tool results carry an `isError` field that is true on failure. A failed call must set it, or the error passes for a successful answer. The call must also include an error message, or Claude is left guessing at the cause.

*Why an `if` check falls short.* With no response, there is nothing to test. The HTTP library raises its own exception, which is not a `ToolError`, and all Claude gets is "Error executing tool find_available_rooms".

*Rejected option.* Raising `ValueError("...")` with an explanation does not solve this. An ordinary Python exception turns `isError` to true, yet its message is not sent to Claude.

*Decision.* Catch the library's exception and raise a `ToolError` that explains the failure.

```python
from mcp.server.mcpserver.exceptions import ToolError

# Inside find_available_rooms:
try:
    rooms = await api.get("/rooms")  # call the booking API
except httpx2.RequestError:  # no response arrived
    raise ToolError(
        "The booking API isn't responding. "
        "Tell the staff member to try again later."
    )
```

The variable `api` holds the tool's connection to the booking API, provided by the `httpx2` library.

*Wording.* An outage is something neither Claude nor the staff member can repair, and the call fails no matter what Claude changes. For failures of that kind, the message tells Claude what to pass on to the person. Here that is to try again later.